Before implementing a call to a Zoom Cobrowse SDK endpoint, a developer should look up the exact scopes on that operation's page in the Zoom API Hub. The reason is that each operation defines its own scope names, and those names are frequently granular. This advice comes from `cobrowse-sdk-api.md`, the Cobrowse SDK API reference in the rest-api skill of the partner-built Zoom plugin for Claude.